`dispatcher/hook.sh` is the hook in Anthropic's openshell-policy quickstart, which runs Claude Managed Agents sessions in NVIDIA OpenShell sandboxes. It has four steps. `admit` takes the profile from the operator's map, reads the agent with the session's token, checks it against the profile, and refuses it if stopped. `policy` supplies a starting policy proved inside the signed ceiling, the file stating the most network access that kind of agent may ever hold. `verify` proves the live policy of a new or existing sandbox. `start` makes a last check for a stop.